In the config file of a florist network's card-message writer sits a homemade constant, 0.0085, which the developer got by taking a negotiated 15 percent off a one-cent billing unit. His totals for Claude in Microsoft Foundry keep coming out too low.

He is counting the discount twice. A Claude Consumption Unit (CCU) has a fixed price of $0.01 USD, and on both Claude in Microsoft Foundry and Claude Platform on AWS a discount is applied at the token-to-CCU conversion, showing up as fewer CCUs metered. Usage worth $400 at the prices in the API section of claude.com/pricing#api becomes $340 after his discount, metered as 34,000 CCU instead of 40,000. Since 100 CCU represent $1.00 USD of fees after discounts, the constant should be 0.01.